**Building a small status panel for batch cancellations. What counters come back, and what does the results link look like?**

In the example response from the Claude API's Cancel a Message Batch endpoint (`POST /v1/messages/batches/{message_batch_id}/cancel`), `request_counts` holds five counters: `canceled`, `errored`, `expired`, `processing` and `succeeded`. The `results_url` field follows the pattern `https://api.anthropic.com/v1/messages/batches/{message_batch_id}/results`. This excerpt shows both fields:

```json
{
  "request_counts": {
    "canceled": 10,
    "errored": 30,
    "expired": 10,
    "processing": 100,
    "succeeded": 50
  },
  "results_url": "https://api.anthropic.com/v1/messages/batches/msgbatch_013Zva2CMHLNnXjNJJKqJ2EF/results"
}
```

Your panel can show `canceled` as the number of canceled requests. The counters are totals, so finding out which requests were canceled takes a look at the batch's individual results.